The `/memory` command in Claude Code lists your CLAUDE.md, CLAUDE.local.md and other memory file locations across user and project scopes. User and project CLAUDE.md entries appear in the list even when those files don't exist yet. Selecting a file opens it in your editor, and a file that's missing is created first. The same command toggles auto memory, the notes Claude writes for itself, on or off and opens what Claude saved.